Nobody watches the output of a nightly agent that triages failed software builds through the Claude API. The on-call engineer cares only about when the final report lands. Her metrics show each API call completing quickly, yet the report arrives late.

The measure she needs is time to finish, which some people call TTLT: how long until a Claude response is complete. For a single request, that is one response. For an agent, the wait that matters is the whole task, meaning every call in the loop plus everything between the calls.

Per-call numbers leave out both the number of calls and the gaps, where tool execution, the network, queues and the application's own processing take their time. She should start the clock when the triage job begins and stop it when the report is complete, and judge any change against that whole-task figure.